A developer at a museum wrote a filter last autumn that skips any generated-file ID beginning with `claude_file_`, because the Compliance API kept rejecting those IDs while she was collecting exhibit drafts from staff chats. The response was a 400 with the message `Invalid claude_gen_file_id format`.

The rejections were a bug. Until December 11, 2026, the Compliance API's generated-file download and metadata endpoints refused IDs with that prefix, and an export could miss files as a result. The release notes of December 28, 2026 stated that both endpoints accept every ID in a chat message's `generated_files` array.

Her filter now drops valid files, so she should remove it and send each ID as it appears in `generated_files`. A colleague's integration that always sent these IDs to the file endpoints needs no change. Both should retry any IDs that got the error.